Two sister brands, a coffee subscription and a tea subscription, share a workspace on Claude Platform on AWS. Their developer proposes protecting it with the coffee brand's AWS KMS key for now, swapping in a different key after a planned reorganization, and deleting the first one.

That plan fails at both later steps. With customer-managed encryption keys (CMEK), attaching a key to a workspace can't be undone: the key can't be removed from the workspace, and it can't be replaced by another. Deleting the KMS key is worse, because Anthropic can't recover the data that the key protects. The developer should settle on the key the company intends to keep before clicking **Save** and **Confirm** on the Claude Console's Data retention page, and should keep that key from being deleted afterward.